**Q: The authorization server's OAuth metadata says nothing about PKCE. Can my MCP client send the challenge anyway and hope it works?**

No, the client has to stop. PKCE protects authorization codes through a secret verifier-challenge pair, and neither OAuth 2.1 nor the PKCE specification defines a way for clients to discover whether a server supports it. The Model Context Protocol (MCP) authorization specification, version 2026-07-28, fills that gap: MCP clients MUST rely on authorization server metadata to verify PKCE support. In OAuth 2.0 Authorization Server Metadata, the field to look for is `code_challenge_methods_supported`. If that field is absent, the authorization server does not support PKCE, and the MCP client MUST refuse to proceed with authorization.